# Review comments on a draft Agent Skill

These notes cover three passages from a draft `SKILL.md`, the instruction file of an Agent Skill. The skill extracts text from PDFs, queries a database and calls an API.

**Passage 1**

```markdown
You can use pypdf, pdfplumber, PyMuPDF, or pdf2image...
```

This is a menu of equal options with no default. When more than one tool could work, pick one and mention alternatives briefly. Suggested replacement:

````markdown
Use pdfplumber for text extraction:

```python
import pdfplumber
```

For scanned PDFs requiring OCR, use pdf2image with pytesseract instead.
````

**Passage 2**

```markdown
Join the `orders` table to `customers` on `customer_id`, filter where
`region = 'EMEA'`, and sum the `amount` column.
```

This is the answer to one exact task and is useful for nothing else. A skill should teach how to approach a class of problems. Rewrite it as a method: read `references/schema.yaml` to find the relevant tables, join them using the `_id` foreign key convention, turn the user's filters into WHERE clauses, then aggregate numeric columns as needed and present a markdown table.

Please don't strip every specific while making this change. Output format templates, constraints such as "never output PII," and tool-specific instructions are all worth keeping. Only the approach has to generalize.

**Passage 3**

```markdown
See references/ for details.
```

The agent learns nothing here about when a file is needed. State the trigger instead, for example "Read `references/api-errors.md` if the API returns a non-200 status code." Progressive disclosure, meaning that context loads on demand instead of up front, is designed to work through conditions like that one.